**Pinegap: An Equity Research Plugin in the Claude Marketplace**

Pinegap is an AI-powered equity research platform. It appears as a plugin in the Claude marketplace at claude.com/marketplace/plugins/pinegap, where an "Add to Claude" link lets a user add it to Claude.

The marketplace listing says whom the platform serves and which work it supports. In its words, Pinegap "helps power the day-to-day fundamental research workflows of buy-side equity analysts and portfolio managers across hedge funds, mutual funds, and RIAs." The term buy-side refers to firms that invest money, and RIA stands for registered investment adviser. The listing describes the work as a range that starts with idea generation and ramping up on new companies and extends to ongoing maintenance research.

Eighteen tools are listed for the plugin. In alphabetical order, as the marketplace shows them, they are:

1. `company-profile`
2. `competitive-landscape`
3. `earnings-price-reactions`
4. `executive-bios`
5. `health`
6. `latest-period`
7. `management-compensation-drivers`
8. `market-quote`
9. `podcast`
10. `primer`
11. `proxy-review`
12. `proxy-voting`
13. `red-flag-governance`
14. `stock-lookup`
15. `value-chain`
16. `watchlist-create`
17. `watchlist-list`
18. `watchlist-update`

Every name is written in lowercase, and names of more than one word are joined with hyphens. Three of the eighteen consist of a single word: `health`, `podcast` and `primer`.